On call for a retail platform, Luis needs a quick view of agent sessions that have not ended up terminated, and his dashboard currently makes one request per state and merges the answers. A single request covers it. The List Sessions endpoint for Claude Managed Agents on Amazon Bedrock, in beta, has a `statuses[]` query parameter that filters by session status. Four values exist: `rescheduling`, `running`, `idle` and `terminated`. To match any of several statuses, he repeats the parameter once per value:

```
GET /anthropic/v1/sessions?statuses[]=rescheduling&statuses[]=running&statuses[]=idle
```

A session is returned when its status equals any one of the listed values. Each item in the response also reports its current state in a `status` field, which uses the same four values.